**Staying on one commit of a GitHub skill until you choose to move**

A skill pulled into a Claude API agent from a GitHub directory URL doesn't follow its branch automatically. `ant apply` (`ant` CLI 1.30.0 or later) downloads and uploads the directory, then sticks with the resolved commit on subsequent runs. This applies to directories of Anthropic's open-source `anthropics/skills` repository and to private repositories, which require `GITHUB_TOKEN` to be set. When you're ready to leave the pinned commit, run with the `--upgrade` flag.

```bash
ant apply --upgrade
```